An astronomy club's observing planner, written in Ruby, streams a long season guide from Claude in an unattended overnight task. The volunteer who maintains it would rather have the task wait through any pause than give up after five quiet minutes.

That five-minute rule is the default of `stream_idle_timeout` in the Anthropic Ruby SDK, which fails a started stream that receives no data for that long. Setting it to `nil` removes the limit, and a number of seconds replaces the default. Either value can go on the client or in `request_options`:

```ruby
anthropic = Anthropic::Client.new(stream_idle_timeout: nil)

stream = anthropic.messages.stream(
  max_tokens: 1024,
  messages: [{role: "user", content: "Plan autumn observing nights"}],
  model: Anthropic::Model::CLAUDE_OPUS_5_6,
  request_options: {stream_idle_timeout: 900} # 15 minutes for this call
)
```

One check remains. If a `timeout` is set on the client or the request, it still ends a stream that outlasts it, whatever the idle setting.